**`platform_message_batch_deleted`**

`platform_message_batch_deleted` is one of the values accepted by the `activity_types[]` query parameter of `GET /v1/compliance/activities`, the activity feed of Claude's Compliance API. The activity means that a Message Batch was deleted, and its results with it, through `DELETE /v1/messages/batches/{message_batch_id}`. The `activity_types[]` filter cannot be combined with `exclude_activity_types[]` in the same request.

```
GET /v1/compliance/activities?activity_types[]=platform_message_batch_deleted
```